A newly created `dream` resource in Claude Managed Agents (a memory-reorganizing job, research preview on the Claude API) comes back complete, with `status` set to `"pending"`. Its `outputs` array is empty, four fields are null, and every `usage` counter is 0.

```json
{
  "type": "dream",
  "id": "drm_01AbCDefGhIjKlMnOpQrStUv",
  "status": "pending",
  "inputs": [
    { "type": "memory_store", "memory_store_id": "memstore_01Hx..." },
    { "type": "sessions", "session_ids": ["sesn_01...", "sesn_02..."] }
  ],
  "outputs": [],
  "model": { "id": "claude-opus-5-6" },
  "instructions": "Focus on coding-style preferences; ignore one-off debugging notes.",
  "session_id": null,
  "created_at": "2026-04-29T17:04:10Z",
  "ended_at": null,
  "archived_at": null,
  "usage": {
    "input_tokens": 0,
    "output_tokens": 0,
    "cache_read_input_tokens": 0,
    "cache_creation_input_tokens": 0
  },
  "error": null
}
```